**How do I put last week's plugin build back in place?**

Take the ID of last week's version and send it as the version to serve. With the Plugins API, which only Claude Enterprise organizations can use, a release pipeline rolls back with the same request that it uses to promote a fresh upload, so one code path handles both cases. The ID goes in `served_version_id`, in a `POST` to the plugin itself. A successful request also pins the plugin, so later uploads are stored without being served, and a plugin cannot be unpinned.

```
POST /v1/organizations/plugins/{plugin_id}

{"served_version_id": "<the earlier version's ID>"}
```